Three kinds of evidence can show that a deal's recorded size is out of date: a pricing email with explicit revised pricing, a meeting that expanded the scope, or a reduced scope that the customer accepted. When the latest email or meeting points to a different size, Claude is to propose a new amount in current → proposed form. Salesforce is the exception, where the `Amount` field gets a flag and no write. These instructions form the amount check of Anthropic's `crm-autopilot` skill in the small-business plugin.